# Glossary: five terms for the browser use tool

These definitions cover the browser use tool on the Claude API, for applications that handle the tool calls themselves with a supported model such as `claude-opus-5-6`. The tool isn't currently available in Claude Managed Agents.

**Executor.** The part of your application that drives the browser and produces tool results. No browser action runs on Anthropic's side.

**Member call.** A `tool_use` block that asks for one browser operation. The operation is whatever appears in `name`, for example `navigate` or `left_click`, and the block is marked `"toolset_name": "browser"`. Its `input` carries that member's parameters and nothing else, so there is no `action` field to parse.

**Batch action.** An assistant turn that holds several member calls, such as `left_click`, then `type`, then `key`. The executor runs them sequentially, in the order they appear, because a later call usually depends on what an earlier one did.

**Agent loop.** The cycle that your application runs. It sends a request whose `tools` array includes `browser_toolset_20260801`, optionally beside other tools, with a prompt that calls for working with webpages. The response arrives with member calls and `stop_reason: "tool_use"`. The executor runs those calls, and the application sends back the results. This repeats until the model answers the user in text.

**Result content.** The `content` of a `tool_result`, which is either a plain string or a list of content blocks. For navigation and tab-management members, a real executor includes a `browser_state` block in the result. After a `navigate`, for instance, that block reports the loaded tab with its `tab_id`, `title`, `url` and `active` values.